A strategy analyst at a department store group has been asked to report, on one sheet, how prepared the company is for AI. He needs a fixed list of areas to check and a consistent scale for each.

The readiness matrix in Anthropic's Enterprise AI Transformation Guide for Retail supplies both. It covers eight dimensions: executive commitment, customer data infrastructure, omnichannel integration, merchandising and planning systems, peak season resilience, brand and content governance, vendor and partner ecosystem, and store technology readiness.

Every dimension receives a score from 1 to 6, grouped into three levels. Scores of 1-2 fall under "Building foundation," 3-4 under "Growing capability," and 5-6 under "Transformation ready." The analyst picks the description that matches his company in each row, records the number, and adds the eight scores so the total can be read against the guide's scoring bands.